Every morning, a script at a fitness app company snapshots Claude's Slack channel settings and compares them with yesterday's. The developer hopes it will answer two questions: who edited a value, and whether channels still match the team's config files.

A settings audit through the Claude Tag API (beta, Claude Enterprise organizations only) tells her what applies in a channel and which level the value comes from. Her two questions each have a better tool.

To find out who changed a setting, she should use Claude Tag Activity Feed events. To check channels against configuration that her team keeps, she should sync settings from version control. The audit stays useful for explaining Claude's behavior in one channel, locating where access is attached, and reporting on how every channel is configured.